**Tutorial: swapping releases on a customized Compose stack**

Suppose that a self-hosted Claude Managed Agents stack has a custom project name, an override file and an egress file. Redeploying its old release takes one round of terminal setup and four steps. Clients and self-started workers are already stopped.

**Clear the model variables.** Compose passes `ANTHROPIC_BASE_URL`, `ANTHROPIC_API_KEY` and `ANTHROPIC_AUTH_TOKEN` from the terminal to the server, and the server then makes its model calls with those values. Unsetting them prevents that.

**Describe the stack.** With extra Compose files, `COMPOSE_FILE` must name all of them, including the base `docker-compose.yml` and the override file. The custom name goes in `COMPOSE_PROJECT_NAME`, and `agents-prod` below is an example.

```bash
unset ANTHROPIC_BASE_URL ANTHROPIC_API_KEY ANTHROPIC_AUTH_TOKEN
export COMPOSE_FILE=docker-compose.yml:docker-compose.override.yml:docker-compose.egress.yml
export COMPOSE_PROJECT_NAME=agents-prod
```

A stack with no extra files and no custom name skips both `export` lines and keeps the `unset` line.

**Swap the releases.** The first step removes a terminal value that would override the idle cleanup setting in `.env`. The second step is a pause, 2 minutes by default, in which idle sandboxes save their memory store files.

```bash
# 1. Clear the terminal value
unset CMA_SANDBOX_WORKSPACE_KEEP

# 2. Wait for idle sandboxes to save

# 3. In the new Compose directory
docker compose stop sandbox
docker compose down

# 4. In the old Compose directory
docker compose up --build -d
```

The directory changes between steps 3 and 4: the shutdown runs where the new release lives, and the startup runs where the stack ran before the upgrade. Should the last command fail, `docker compose logs` comes next.